**Briefing: quick write in Claude Desktop**

*What was announced.* The Claude changelog entry of December 17, 2026, titled "Dictate with quick write," introduced a voice feature called quick write. It lets a person dictate with Claude into other apps on their computer. The words they speak are typed at the position of the text cursor.

*Status.* On the date of the announcement, quick write was rolling out in beta.

*Where it runs.* Quick write is part of Claude Desktop. The supported operating systems are macOS, Windows, and Linux (X11).

*Which plans.* As of December 17, 2026, the beta rollout covered four plans: Free, Pro, Max, and Ultra. The changelog files the entry under the Individual account type, the Desktop surface, and the Voice feature.

*Computers under a device policy.* One condition applies to computers that have a Claude device policy. On such a computer, quick write stays off until an admin turns it on. Someone on a listed plan and a supported operating system still has to wait for that admin step if the policy is present on their machine.

*What it is useful for.* Because the text lands wherever the cursor sits, the output appears in the app the person is already working in. The changelog's example is email: a user can place the cursor in a draft and dictate a long message right there.